Supersei CRM, the connector that lets Claude run a Supersei sales CRM workspace, has rules for deleting and for recording changes, as stated in its Claude marketplace listing. Deletes are two-step. Lead deletes, specifically, go to a recycle bin. Every change appears on the lead timeline, with the name of the user on whose behalf Claude acted.